**From answering to acting: Michael Truell's argument in four steps**

Cursor co-founder Michael Truell returned several times to one idea in his Q&A with Anthropic: AI is moving from answering questions to carrying out tasks. His remarks about Cursor, an AI coding platform, can be arranged as four steps.

**Step 1: the old constraint.** Software once had to be spelled out exactly, since computers could not fill in gaps.

**Step 2: the model change.** Claude Sonnet 3.5, then 3.7, then Sonnet 4 were big step-ups, Truell said. Intelligence, model UX, personality and the ability to write clean code all improved. The improvement he rated most important was "the ability to take action and take on whole tasks instead of just answering queries."

**Step 3: the effect on the product.** A lot of that capability now ships inside the models, so each release opens new possibilities in Cursor. Truell added that during the 12 months before the interview, models had become able to do longer and longer range work, with real consequences for the company. Building software was starting to resemble working with a human colleague. In Cursor that meant asking a bunch of helpers to build parts of your software, and people without an engineering background could make internal tools purpose-built for their own workflow.

**Step 4: the outlook.** Truell saw coding as a bellwether for other fields, where the same shift toward action is fertile ground for founders. Cursor was most excited about agents that run productively for hours or days and really work with you. It was also excited about companies starting to have internal software factories that keep improving their software on autopilot.